**Passing my own search hits to Claude so it can cite them (C#)**

*My app looks up snippets, each with a URL and a title. How do I give one to Claude in the C# SDK, and how do I recognize a citation to it afterwards?*

Add a `SearchResultBlockParam` to the user message's `List<ContentBlockParam>`, the same list that holds text, images and documents in the Anthropic C# SDK. It takes a `Source`, a `Title`, the snippet text in `Content`, and a `Citations` setting:

```csharp
new SearchResultBlockParam
{
    Source = "https://docs.example.com/api",
    Title = "API Reference",
    Content = [new() { Text = "Rate limit: 1000 requests per hour." }],
    Citations = new() { Enabled = true },
},
```

A citation to this block shows up in `TextBlock.Citations` as a `CitationsSearchResultLocation`, with `Citations` in the plural. Read its `CitedText` and `Source` properties to display the reference.